# Worked example: from a warning to a higher limit on a Claude apps gateway

Priya uses Claude Desktop 20.10192.0 through her company's Claude apps gateway, which gives her a monthly spend limit.

**The warnings.** At 75% of the spend limit, a notice appears above her message box, and it appears again from 95%. These are the spend limit shares in version 20.3155.0 or later, where the notice starts at 90% for a 5-hour limit and 75% for a weekly limit. A user past several of these shares gets the notice for the closest limit. Versions before 20.3155.0 use 75% and 95% for any limit.

**The request.** Priya reaches her limit and clicks **Request more**. From version 20.10192.0, users at or near their own weekly or monthly spend limit get this button when all three conditions hold:

1. The gateway's version supports these requests.
2. The gateway's configuration sets `admin_groups` and leaves `blocked_message` unset.
3. The user isn't in `admin_groups`.

**The admin's side.** Tomas belongs to `admin_groups`. No email reaches him, because the gateway sends none about requests. He opens Claude Desktop's account menu and sees a count of open requests beside **Apps gateway admin**. That page lets him raise a user's limit, raise a group's budget, or dismiss a request, and he raises Priya's limit.

**Checking for others.** Tomas also runs 20.10192.0 or later, and the gateway's version supports the feature, so the page tells him how many users a spend limit blocks at the moment. He clicks the number to list those users.